**Do `access_token` and the server URL go at the top level of the credential?**

*I'm writing the JSON for an MCP OAuth credential in a Claude Managed Agents vault and I'm not sure about the layout or the expiry format.*

The top level has `display_name` and an `auth` object, and everything else sits inside `auth`: `type` set to `"mcp_oauth"`, `mcp_server_url`, `access_token` and `expires_at`, which is a timestamp.

```json
{
  "display_name": "Notion (workspace-foo)",
  "auth": {
    "type": "mcp_oauth",
    "mcp_server_url": "https://mcp.notion.com/mcp",
    "access_token": "<current access token>",
    "expires_at": "2026-04-02T14:00:00Z"
  }
}
```

`auth` can also take an optional `refresh` block, left out above. Adding it enables automatic token renewal. Without it, the agent loses access to the MCP server when the access token expires.